**Availability of the Plugins API**

The Plugins API, which includes the Delete Plugin endpoint (`DELETE /v1/organizations/plugins/{plugin_id}`) for permanently removing a Plugin and its versions, is available to Claude Enterprise organizations only. Two kinds of organization are excluded. Claude Platform (Claude Console) organizations cannot use it, and neither can organizations that have HIPAA readiness enabled.